The Release channel setting, which selects Stable or Latest updates for Claude Desktop, appears grayed out when Claude for Windows was installed with an older installer. Changing the channel in that situation requires reinstalling Claude Desktop from the Claude downloads page. Reinstalling can put data stored on the computer at risk, so save anything you need before starting.